**Do compaction on demand and Resumable Messages exist on Bedrock, or only on the Claude API?**

Both are available on Amazon Bedrock's `bedrock-runtime` endpoint, in beta, through the InvokeModel API. Compaction on demand, which summarizes a conversation, is limited to supported models and needs InvokeModel rather than Converse. The Anthropic SDK calls InvokeModel on this endpoint and places betas in the request body. This Python request uses compaction with Claude Opus 4.6 (install with `pip install -U "anthropic[bedrock]<2"` for that model):

```python
from anthropic import AnthropicBedrock

client = AnthropicBedrock(aws_region="us-west-2")

response = client.beta.messages.create(
    model="global.anthropic.claude-opus-4-6-v1",
    max_tokens=16000,
    betas=["compact-2026-09-04"],
    messages=[
        {"role": "user", "content": "Name the main entities for a recipe app."},
        {"role": "assistant", "content": "Recipe, Ingredient, and Step."},
        {"role": "user", "content": "Now suggest field names for Recipe."},
    ],
    compaction={"type": "summarize"},
)
print(f"Stop reason: {response.stop_reason}")
```